**Are AllowedCallers and InputExamples mutually exclusive?**

*I load tool definitions from a config file and need Go types for these two fields. Also, someone told me a tool has to pick one or the other. True?*

No, a single `anthropic.ToolParam` can set both. In the Anthropic Go SDK, `AllowedCallers` (programmatic tool calling, where code execution calls your tool) is a `[]string`, and `InputExamples` (sample inputs for the tool) is a `[]map[string]any`. Neither requires a beta namespace or header on the Claude API.

```go
{OfTool: &anthropic.ToolParam{
    Name:           "lookup_order",
    Description:    anthropic.String("Look up an order by id. Returns it as JSON."),
    InputSchema:    anthropic.ToolInputSchemaParam{Properties: map[string]any{"order_id": map[string]any{"type": "string"}}, Required: []string{"order_id"}},
    AllowedCallers: []string{"code_execution_20260120"},
    InputExamples:  []map[string]any{{"order_id": "A-1001"}},
}},
```

Because this tool sets `AllowedCallers`, declare `CodeExecutionTool20260120Param` beside it in `Tools`.